Monitoring with the Rate Limits API, part of the Claude Admin API, takes two forms. A headroom review compares the configured limits with past usage, and the usage figures come from a separate API, the Usage and Cost Analytics API. A workspace audit looks at overrides, which are limit values stored on an individual workspace, and verifies that they match what the organization's provisioning automation expects.